A ski resort's lift-status service, written in Rust, has a new route that Claude Managed Agents calls when something happens with the resort's agent. The developer has the request's bytes and headers in hand and wants one call that establishes whether the delivery is genuine.

These incoming calls are Managed Agents webhooks, and the Rust SDK verifies them with a beta method:

```rust
let event = client.beta().webhooks().verify(&body, &headers)?;
```

The first argument is the raw request body, as it arrived. The second is the headers of the same delivery. The method checks the signature and the timestamp, then returns the parsed event. It sits under `client.beta()` like the other Managed Agents methods. A client built with `Client::from_env()` takes the signing secret from `ANTHROPIC_WEBHOOK_SIGNING_KEY`.